No change from the post-parity cleanup of a language port merges without the user's sign-off. Before that approval, Claude halts and presents the parity results for each fix along with the table classifying every deferred-work marker as either "fix now" or "document and close". This stopping point is written into `prompts/06-post-parity.md`, the post-parity burndown prompt that Anthropic publishes in its Claude Code Migration Kit.